**I'm new to Claude at work. Do I have to decide between chat and Cowork before I type my request?**

Not if your Claude Enterprise organization has Unified Claude turned on. Unified Claude is Anthropic's one experience for chat and Cowork, and with it on, members don't pick either one before starting a task. You simply begin a conversation, which always opens as a chat. If the work turns out to need code or files, Claude carries it on in an Anthropic-managed cloud sandbox. This depends on the setting being enabled for your organization. New Enterprise organizations have it on by default, while organizations with zero data retention for Claude Code, HIPAA, or customer-managed keys remain on their current setup.